# A conversation about porting a Claude agent to Amazon Bedrock

*Two engineers go through a first-party Claude API agent that is moving to Bedrock.*

**Priya:** The agent sends `task-budgets-2026-03-13`. Does that carry over?

**Tomás:** No. Task budgets are in beta under that header on the Claude API, Claude Platform on AWS, Vertex AI and Microsoft Foundry. Bedrock is the one of the five without them.

**Priya:** And fast mode?

**Tomás:** Bedrock doesn't support it, and Claude Platform on AWS doesn't either, so staying within AWS won't restore it. Vertex AI has it only for Claude Fable 5.2 and Claude Mythos 5.2, plus Claude Opus 5.6 if the Fast Mode page lists it there. Foundry serves it for Claude Opus 5.5 only when hosted on Azure, as a separate `claude-opus-5-5-fast` deployment.

**Priya:** We also insert system messages partway through a conversation.

**Tomás:** Those are generally available on all five platforms, Bedrock included, but the Bedrock API you pick matters. Converse takes none. InvokeModel takes them on a shorter model list that leaves out ARN-versioned models and older Mythos models.

**Priya:** Some of those messages set `effort` through `output_config`.

**Tomás:** That's per-message effort, a beta, and Bedrock keeps two lists for it. Claude in Amazon Bedrock covers Claude Fable 5.1, Claude Mythos 5.1 and Claude Opus 5.5. InvokeModel covers Claude Opus 5.6, Claude Sonnet 5.6, Claude Fable 5.2, Claude Mythos 5.2, Claude Fable 5.1 and Claude Opus 5.5. With InvokeModel, the beta value belongs in the request body:

```json
{
  "anthropic_beta": ["mid-conversation-output-config-2026-07-01"]
}
```

**Priya:** So Claude Opus 5.5 and Claude Fable 5.1 get per-message effort through either route.

**Tomás:** Right, those two appear on both lists.